A tenant administrator who wants to decide which organization (workspace) a person lands in might look first at the Organizations page of Claude for Government, since that page shows every organization in the tenant. The setting isn't there. Placement of users is handled by routing rules, and those are found on a different page, Identity and access.